Although a vault in Claude Managed Agents (beta) holds the credentials of a single end user, its scope is the whole workspace. Any API key that has access to the workspace can reference the vault, and the credentials in it, while creating a session. That includes keys other than the one that created the vault. Revoking access is done by deletion: remove either the individual credential or the entire vault.